Last write wins is the rule for unconditional agent updates in the Claude Managed Agents beta. Say two scripts each send a different `description` to one agent at about the same time. Both requests can complete without an error, and only the later text is stored; a shared `metadata` key behaves the same way. A burst of too many simultaneous writes to the agent can also make a request fail with a 429 error. An update becomes unconditional when its optional `version` field is omitted.